A one-time change of API key doesn't require editing `ANTHROPIC_API_KEY` for the Claude Platform `ant` CLI. Pipe the other key to the command and pass `--api-key-stdin`; the override lasts for that run alone. Keep one exception in mind: in the latest `ant`, the rules for how API requests treat a named profile (which credentials are ignored, which base URL is used, and when a signed-out or nonexistent profile causes failure) hold unless a key or token is piped in.